A quality engineer wants to read a value straight out of a loaded web page during an automated session, using a line of script, and she is unsure whether to write it like the body of a function that hands back a result.

The `javascript_exec` action in the Claude beta Messages API's browser toolset executes JavaScript in the page context. The code goes in the `text` field of `BetaBrowserJavaScriptExecInput`, alongside an optional `tab_id`. It runs with access to the DOM, `window` and page variables.

The action returns the value of the last expression, so the code is written as the expression to evaluate and must not use `return`. If the page defines a variable named `cartTotal`, this input gives back its value:

```json
{"text": "cartTotal"}
```

Writing `return cartTotal` would be the wrong form for this action.